A newer version of the Claude model behind a literature-search tool has come out, and the developer assumes that swapping it in will be both cheaper and better. Neither is guaranteed. Across Anthropic's tested upgrades, cost fell by up to 40% on typical workloads and by up to 87% per solved task on a coding benchmark, but two upgrades cost more in some tests. Quality showed no loss on SWE-bench Pro or Terminal-Bench 3 and rose on most upgrades, yet Claude Fable 5.2 scored lower on one research benchmark, a relevant warning for a research product. Latency was neutral. The developer tests the upgrade on the tool's own tasks, compares cost per completed task rather than per token, and runs the new model in shadow on a slice of traffic before cutover.